Before Claude writes to or deletes anything in Customer.io, it states which account and which workspace will be changed and holds off until the user says yes; a call carrying names that don't match is refused by the server. A user can also see a write in advance through a dry run. These safety measures are claimed in the Claude marketplace listing for the Customer.io connector.